**Holding tokens and client information in a Python MCP client**

A Python client that authenticates to an MCP (Model Context Protocol) server with client credentials needs somewhere to keep its tokens and its client information. The developer writes a class with an async getter and setter for each, and the getters return `None` while nothing is stored. The types `OAuthToken` and `OAuthClientInformationFull` are imported from `mcp.shared.auth`. An instance goes to either client credentials provider through the argument named `storage`.

```python
from mcp.shared.auth import OAuthClientInformationFull, OAuthToken


class InMemoryTokenStorage:
    def __init__(self) -> None:
        self.tokens: OAuthToken | None = None
        self.client_info: OAuthClientInformationFull | None = None

    async def get_tokens(self) -> OAuthToken | None:
        return self.tokens

    async def set_tokens(self, tokens: OAuthToken) -> None:
        self.tokens = tokens

    async def get_client_info(self) -> OAuthClientInformationFull | None:
        return self.client_info

    async def set_client_info(self, client_info: OAuthClientInformationFull) -> None:
        self.client_info = client_info
```